Turning a prompt into a reply takes four steps inside a Claude model such as "claude-haiku-4-5": splitting the text into chunks, representing each chunk as numbers that capture its possible meanings, adjusting those numbers to fit the neighboring words, and choosing output words one at a time. In order, these stages are named tokenization, embedding, contextualization, and generation, and they run after a request reaches Anthropic through the Anthropic API.